Counsel for an event-planning software company asks the engineering lead for two signed agreements: one covering the company's own use of Anthropic's safeguards program and one covering use by its client venues. The lead sees more than one terms card in Anthropic's portal and wonders which belongs to which.

One card covers both. The terms for Enterprise Frontier Safeguards (EFS) are accepted in the Verification Portal at portal.anthropic.com, on the **Enterprise Frontier Safeguards** card under **Programs**. Those terms cover the company's own use of EFS and its customers' use. Any other terms card is for separate terms.

Before accepting, the admin checks that the card mentions customers, and chooses **Customer use** when asked if it doesn't. After accepting the current terms, the admin follows the EFS card's setup steps until they lead to the Claude Console, where the setup for Claude Platform continues.